A translation kiosk for a train station routes requests among Claude Haiku 5.5, Claude Sonnet 5.5 and Claude Opus 5. Its developer wants every answer to start without preliminary reasoning and has put one constant in the config file for all three models. One route fails.

A single constant cannot work, because the `thinking` value that turns thinking off is chosen per model:

| Model | `thinking` value |
|---|---|
| Claude Sonnet 5.5 | `{"type": "between_tools"}` |
| Claude Opus 5 | `{"type": "disabled"}` |
| Claude Haiku 5.5 | `{"type": "disabled"}` |

The config needs a lookup keyed on the model. It also needs a cap on effort, the level set in `output_config.effort`: with thinking off, each of these three models requires `high` or lower. A request at `xhigh` or `max` with thinking off is rejected with a 400 error.